How many florist and caterer pages can one question pull in? The developer of a wedding vendor comparison app assumed some built-in ceiling and never set one.

The web fetch tool in the Claude Messages API has no default limit on fetches. A cap comes from the optional `max_uses` parameter, which bounds the fetches in a single turn:

```json
{"type": "web_fetch_20250910", "name": "web_fetch", "max_uses": 10}
```

One exception matters if the app later adopts Resumable Messages, which are in beta. When a turn is resumed with a resumption token, `max_uses` is applied to each request separately and no longer to the whole turn, so the turn's total can rise above ten. The parameter belongs to the Messages API tool; web fetch in the Claude Managed Agents toolset comes without `max_uses`.